The head of legal at a growing startup knows instinctively which AI ideas he would block, but nothing is written down. The cold-start-interview skill of Anthropic's ai-governance-legal plugin (claude-for-legal repository) expects this. It describes the AI use case registry, a record of which AI uses a company allows, as the equivalent of the DPA (data processing agreement) playbook for AI governance, and says most teams have implicit red lines but rarely write them down.

When no document exists, Claude does not ask for a formal one. It extracts the registry conversationally from examples, asking about the most common use case categories for the company's context and walking through each. Its framing is: "I'll give you some scenarios — tell me if they'd be a yes, a conditional yes, or a hard no at your company."